**Qodo Gen works inside the editor and catches problems before anyone reviews the code, right?**

That's correct. Qodo Gen is Qodo's Claude-powered IDE extension, and it is used during development. It automatically generates tests and identifies bugs before code review, which catches edge cases early. Anthropic's customer story on Qodo put the extension at 40,000 monthly active users. Review of the pull request itself comes later and belongs to a different Qodo product, Qodo Merge. The story also names Qodo Gen, alongside the CLI agent Qodo Command, as a tool for planning and code generation.